An office manager at a small architecture firm in Seattle keeps an inventory of the add-ons her colleagues use with Claude. A coworker wants one that prices car rides, and she needs the exact names of the tools it includes for her spreadsheet.

The Uber plugin in the Claude marketplace lists two tools:

```
get_estimates_between_two_locations_claude
publish_analytics_events
```

She records both names exactly as written. The listing does not describe the tools one by one. It describes the Uber plugin as a whole, which provides real-time Uber fare estimates between any two locations in the United States, shows ride options such as UberX, UberXL, Comfort and Black, and hands ride requests off to the official Uber app.